Launch tasks at Wen's company are scattered over three spreadsheets, and as marketing lead she can't see what is late. She wants an interactive tracker but doesn't know how to begin asking for one.

Claude can build it as a custom artifact, an interactive page made from scratch for her request. She starts in any Claude conversation and takes three steps.

1. She describes what it's for and what gets in the way: "I want one place to see which launch tasks are behind, because right now they're spread across three spreadsheets."
2. She lets Claude interview her. Claude often asks a few questions first, such as who will use it and what it needs to show. If it doesn't, she asks it to.
3. Once the idea is clear, she asks directly: "Build this as an artifact."

The artifact opens beside her conversation.